**What is the view-pdf skill in Anthropic's knowledge-work-plugins repo actually for?**

It is an interactive PDF viewer. The view-pdf skill belongs to the pdf-viewer plugin in Anthropic's GitHub repository anthropics/knowledge-work-plugins, and it gives Claude access to a local PDF server that renders documents in a live viewer. With a document open there, the user and Claude can work on it together: annotate it, highlight passages, apply stamps, fill form fields, place a signature or initials, and review the markup. Each change comes with real-time visual feedback, so the user sees the result on the page as the work proceeds. The skill is meant for requests to open, show or view a PDF and collaborate on it visually.